A live scoreboard changes from minute to minute, while a published reference article rarely changes at all. An application on the Claude API should treat the two differently when it fetches them. For the scoreboard, or for any page that a user explicitly asks to see fresh, the added latency of skipping the cache is worth accepting. For the article it is not. The web fetch tool's switch for this is `use_cache`: `false` fetches fresh content, and `true` is the default. It requires `web_fetch_20260309` or a later version, which Azure-hosted Microsoft Foundry deployments lack.